Picture a request builder that strips optional settings from follow-up calls to keep them small. On a Claude API message thread (beta, header `message-threads-2026-08-12`, a conversation the Messages API holds between requests), that shortcut fails if the thread began with server-side fallback configured: the follow-up that lacks the setting is rejected with a 400 `thread_fingerprint_mismatch`. Introducing the setting midway through a thread that started without it gets the same rejection. The setting is `fallbacks`. Send it on all of a thread's requests or on none of them, and adjust its value between turns if you need to.